**Q: Suppose someone sends me contracts and one "file" is really a symlink to my credentials. Would the Claude for Healthcare contracts skill ingest it?**

By the README's account, no. The documents server's scan never follows symlinks, and anything that isn't a regular file reached through regular directories is reported as excluded and left unread. A link named `innocent.txt` therefore can't pull another corpus or a credentials file into the database. Filesystem paths enter in one module, `servers/documents/src/ingest.mjs`, and only through the two tools that take a directory, `corpus_register` and `corpus_prepare`. Both canonicalize the root, resolving symlinks, and require a real directory. Every other tool takes names and ids.